**Can a mod's approval override `deny`, `ask`, or `PreToolUse`?**

In Claude Code, a mod installed by a user may approve one of Claude's tool calls, but by default that approval won't lift a `deny` rule's refusal, suppress the prompt from an `ask` rule, or undo a block from a `PreToolUse` hook. The rule or hook can live in any settings file. This behavior depends on the session having loaded the built-in guard, the policy mod named `sec-default@builtin` that runs ahead of users' mods.